**How should I write the command for a Claude Code hook that I deliver from the Enterprise Admin Console?**

*I'm new to hooks and was going to put the whole command line, arguments included, in one string.*

Give the program's full path in `command` and put its arguments in `args`. Written that way, the hook makes Claude Code launch the program directly, with no shell involved. A hook entry looks like this:

```json
{
  "type": "command",
  "command": "/opt/corp/bin/license-scan",
  "args": ["--stdin"],
  "onFailure": "block"
}
```

Here `/opt/corp/bin/license-scan` is the full path and `--stdin` is passed as an argument. The console doesn't install the program, so it has to exist at that path on each computer. Console-delivered hooks need Claude Code 2.1.336 or later.